Some outcomes of a Claude-powered app cost too much to measure in every round of tuning. In that situation the rounds can be scored on a stand-in behavior, provided the swap is openly declared at the outset and the version that wins gets a single run against the real eval when the loop finishes. The stand-in is known as a behavioral proxy, and these are the terms on which `/claude-api hillclimb`, the eval-driven improvement flow, uses one.